A warehouse manager got a working setup from a friend with a Mac, but its folder paths begin with `/Users/` and his office PC runs Windows. He needs to know how to write his own folders.

He is configuring the Filesystem Server, a local Model Context Protocol (MCP) server that gives Claude Desktop access to chosen directories. In `%APPDATA%\Claude\claude_desktop_config.json` on Windows, the directory paths are written with doubled backslashes:

```json
{
  "mcpServers": {
    "filesystem": {
      "command": "npx",
      "args": [
        "-y",
        "@modelcontextprotocol/server-filesystem@2.4.1",
        "C:\\Users\\username\\Desktop",
        "C:\\Users\\username\\Downloads"
      ]
    }
  }
}
```

The rest matches the macOS version. He swaps `username` for his real computer username and keeps each path absolute, not relative. Any directory he adds follows the same doubled form, and it should be one he is comfortable letting Claude read and modify.